The platform team at a podcast hosting service holds a key set file and an issuer URL from its self-hosted Claude Managed Agents deployment. What the team lacks is a way to make Keycloak treat that deployment as the signer of the workload authorization grants it will send.

In the realm created for the MCP server, the deployment is registered as an identity provider of the **JWT Authorization Grant** type. The steps are short:

1. Add the provider and give it the deployment's issuer URL.
2. Turn off **Use JWKS URL**.
3. Paste the deployment's key set into **Validating public key**.

The pasted copy needs upkeep. When the deployment gets a new key set, the team replaces the set at once in this provider and in the deployment's Keycloak client.